`countTokens` is written in camelCase in the Anthropic TypeScript SDK, while the field holding its result keeps a snake_case name, `input_tokens`. The method calls the Claude API's token counting endpoint, is awaited, and receives an object with `model` and `messages`. In this snippet, `client` is the SDK client, `model` is the model ID intended for inference, and `messages` holds the text to count:

```typescript
const resp = await client.messages.countTokens({model, messages});
console.log(resp.input_tokens);
```